# Decision guide: flag it, name it or check it in tax-season-organizer

Anthropic's `tax-season-organizer` skill, in the small-business plugin, prepares US 1099 packages and quarterly estimates for an accountant. Several situations during 1099 prep could tempt a preparer to drop or duplicate something quietly. The skill gives Claude a specific response to each.

**Is the payee a corporation?** Payees marked Inc. or Corp., and LLCs taxed as a C or S corp, usually do not need a 1099-NEC. The response is to note the exemption and flag the payee for the accountant to confirm. Automatic exclusion is ruled out.

**Is Square connected?** Report it as a source that has nothing to contribute. Its connector shows no payments to outside parties, because payouts land in the owner's own bank account and contractor pay is held in Square Payroll, beyond the connector's reach. Dropping Square from the output without comment is what the skill warns against.

**Is Gusto connected?** Use its record of payroll actually run (wages, withholdings, contractor payments) and reconcile contractor payments against what Gusto has already filed. The same data spares the quarterly estimate from guessing payroll figures.

**Does Gusto show a 1099 already issued for this payee?** Flag the payee and do not prepare a second one.

**Are Ramp or Expensify connected?** Their vendor payment detail helps confirm that the 1099 list is complete, while their card spend and expense detail feed the deduction side of the quarterly estimate. Expensify's receipt filter identifies expenses that will not survive substantiation.

**Do two payee names look alike?** Send them to human review as likely duplicates and keep them unmerged.